**My understanding is that as soon as we stop using a setup token for our Claude Enterprise MCP tunnel, server certificate upkeep falls on us. Correct?**

Only for one of the two alternatives. There are three certificate options: setup token, your own CA (certificate authority), and your own server certificate. You issue the server certificate for the tunnel stack's proxy only under the last one, and because you issue it, you also check and renew it.

With "your own CA", you drop the setup token but the stack's setup component still issues and renews the server certificate, exactly as it does with a setup token. Replacing the CA in time is a separate matter and applies to all three options.